**Q: I was about to write a preprocessing step that trims long pages before Claude sees them. Is something like that built in?**

Yes. The Claude API's web fetch tool has dynamic filtering in `web_fetch_20260209` and later versions. Claude writes and runs code that keeps the relevant parts of fetched content and discards the rest before it enters the context window, which lowers token consumption. It is available with Claude 4.6 and later models and Claude Mythos Preview. The filtering runs on the code execution tool, which the API enables automatically, so you don't add it to `tools`.

One caveat concerns Zero Data Retention (ZDR): because of this filtering, these versions are not eligible for Legacy ZDR or EFS ZDR by default. A Python tool definition looks like this:

```python
tools=[{"type": "web_fetch_20260318", "name": "web_fetch"}]
```